**Q: Of everything Presien built with Claude, which capability counts as the biggest step forward?**

A: Anthropic's case study on Presien calls the end-to-end agentic workflow the biggest leap. A safety manager issues a single instruction for a complex, multi-step task, and Claude executes the full sequence. These workflows don't have to be one-off requests. They can also be saved as a repeatable agent that runs continuously, recognizes a repeat scenario and deploys the workflow. Presien is a physical AI company in construction and mining, and it connected Claude to its worksite data through MCP for its /loop platform.